The Claude Console for Claude Models on Google Cloud (Anthropic managed) opens only for someone whose IAM role allows it. Among the three predefined roles, that is `roles/claude.admin` on the project; `roles/claude.viewer` and `roles/claude.user` don't qualify. When you click **Open Claude Console**, Google Cloud checks your IAM access and then redirects the browser to `platform.claude.com`. If a Google page says "Access blocked", ask your Google Workspace or Cloud Identity administrator to allow the Claude Console.